**`mcp_servers` in `ClaudeAgentOptions` (Python)**

The `mcp_servers` parameter of `ClaudeAgentOptions`, in the Claude Agent SDK for Python, attaches MCP (Model Context Protocol) servers to an agent. For a local server, it takes a dictionary in which each key is a server name and each value holds a `command` and a list of `args`. This definition names the server `git`, with `git_repo_root` holding the path to the repository's root:

```python
from claude_agent_sdk import ClaudeAgentOptions

git_mcp = {
    "git": {
        "command": "uv",
        "args": ["run", "python", "-m", "mcp_server_git", "--repository", git_repo_root],
    }
}

options = ClaudeAgentOptions(model="claude-opus-5-5", mcp_servers=git_mcp)
```